**Design note: from a single run to a row in the `claude plugin eval` table**

The unit of work in Claude Code's `claude plugin eval` is the run. A run takes one test case, meaning a prompt plus its pass/fail graders, and executes it in a new Claude Code session that is isolated and non-interactive and has the plugin loaded. The prompt is sent, and the run ends when Claude finishes or when the case's turn or time limit is reached.

Graders act after the run ends. Each has one of three things to examine: the final reply, the transcript, or a file that Claude created.

Runs multiply in a predictable way. A suite needs about cases × runs agent runs with the plugin, then as many again for the no-plugin baseline, which repeats cases without the plugin. At the default of three runs, a single case therefore takes six agent runs. Graders of type `llm` or `baseline` add three short judge calls each, per run.

The summary table folds this work into one row per case:

| Column | Content |
|---|---|
| `CASE` | The case |
| `WITH` | Score with the plugin loaded |
| `W/OUT` | Score without the plugin |
| `Δ` | The difference, positive when the plugin raised the score |
| `RUNS` | Run count, `6` for a default case run both ways |
| `COST` | List-price estimate of the model calls |
| `NOTES` | Highest-weight failing grader's explanation, or the run's error |

`NOTES` is taken from the runs that had the plugin loaded, known as the with-arm.